**Q: Our PRDs have a house format that reviewers expect. How do I keep Claude Cowork from handing me a generic-looking spec?**

Name your template file in the prompt. Put your organization's PRD (product requirements document) template in the working folder that Claude Cowork reads from, and tell Cowork to draft in it, for example: "draft it in prd-template.docx." Naming the file sends the draft into your team's section order and depth, so the output reads like one of your own documents rather than a generic spec. A real template is also one of the inputs that improves the draft more than any rewording of the prompt, along with one PRD you like and honest interview answers.